**Q: Broker sign-in on Claude Desktop on 3P with Foundry: does the app keep a refresh token?**

No. When `inferenceFoundryAuthFlow` is `broker`, in-app Entra ID sign-in to Microsoft Foundry runs through the operating system's identity broker, which is Web Account Manager on Windows or Company Portal on macOS. The broker holds the credential, and Claude Desktop stores only a reference to the signed-in account. The device-code and browser flows differ: in those, the app itself stores the refresh token, encrypted with Keychain on macOS or DPAPI on Windows. The broker flow does not work on Linux.